**After the outer client is converted, check what is attached to it**

A developer upgrading the `anthropic` Python SDK to 1.x may rebuild the HTTP client passed to `Anthropic(...)` on `httpx2` and consider the job done. Custom authentication logic and request or response callbacks hang off that client, though, and they may still refer to the old `httpx` library. Both move as well. The authentication piece is any flow written against `httpx.Auth`, and the callbacks are the `event_hooks` callables, whose annotations change along these lines:

```python
def on_request(request: httpx.Request): ...    # 0.x
def on_request(request: httpx2.Request): ...   # 1.x
```